Clicks, impressions, positions, crawl stats and keyword research for Bing can be reported on from within Claude, according to a plugin listing in the Claude marketplace. A user who wants to see how many Bing clicks and impressions a site received would be asking for two of those five report subjects. The listing attributes this reporting to Markifact's Bing Webmaster Tools MCP, and the plugin is called Bing Webmaster Tools by Markifact.